**Single-session split versus two-session split**

A single-session split puts the reading agent and the acting agent in one Claude Managed Agents (beta) multiagent session. It gives them different tools and different conversations, and nothing more: the sandbox, the files in it and the vault credentials are common to every agent in the session. A two-session split is the stronger form. Each session has its own environment and its own vault, and your application carries only fixed fields, for example an order ID, from one session to the other.